Nine skills, which the marketplace listing calls "instruction-only", come with the Claude plugin for reviewing Merchant Center product feeds. That plugin is Google Merchant Center - Automations.app, found in the Claude marketplace on claude.com. The same listing that gives the count of 9 instruction-only skills says the plugin works from Merchant Center exports or authorized read-only reports to audit feeds and prioritize fixes.